What a Claude API token from the `ant` CLI carries in permissions is settled at login, stored with the profile, and repeated on each token that profile mints. Changing the stored value through `ant profile set` is like any other config edit: it waits for the next `ant auth login` before taking effect. To check the result, look at the active token:

```sh
ant auth status
```

The stored value is the profile's OAuth scope set, kept under the key `scope` and requested with the login flag `--scope`.